# Briefing: where content in a `/pre-meeting` prep document may come from

**Subject.** The `/pre-meeting` skill in Anthropic's Claude for Financial Advisors plugin, which assembles a client review prep document for a financial advisor. Four of its rules govern the origin of what appears in that document and in connected systems.

**Outside content.** Material from beyond the client's own records may enter the document only through a connected, vetted provider. A web search that Claude chose to run does not qualify, nor does a fetched link or something recalled from memory. A search that the advisor asks for counts as the advisor's own. When no vetted provider is connected, the document draws on no outside source whatsoever.

**The research platform.** The skill lists a research platform, for example Capital Group, as data source 9. A subagent named `research-read` reads it for at most three topics, and each dispatch carries the topic and nothing else. The returned entries go at the top of the Talking Points part of the document, as returned. Without a topic, or without a connector, the document is silent about the research platform.

**Client figures.** Performance numbers, plan probabilities and client details must never be fabricated. If a system is unavailable and the advisor cannot supply the data either, Claude is told to mark that part of the document as pending.

**Holdings.** The analytics platform runs risk and stress-test analytics on a saved portfolio. The skill forbids saving one that rests on positions the advisor did not supply. A proxy for a position that would not resolve is never Claude's own pick, even when Claude is asked to choose one.